On Sunday mornings, a fantasy football app gets questions about six players at a time. Its system prompt already has a one-line request for simultaneous lookups, yet the logs still show Claude fetching stats player by player.

For Claude 4 and later models in the Claude API, a stronger system prompt for parallel tool use (several tool calls in one response) is recommended when the default isn't sufficient:

```text
<use_parallel_tool_calls>
For maximum efficiency, whenever you perform multiple independent operations, invoke all relevant tools simultaneously rather than sequentially. Prioritize calling tools in parallel whenever possible. For example, when reading 3 files, run 3 tool calls in parallel to read all 3 files into context at the same time. When running multiple read-only commands like `ls` or `list_dir`, always run all of the commands in parallel. Err on the side of maximizing parallel tool calls rather than running too many tools sequentially.
</use_parallel_tool_calls>
```

The tags enclose the whole instruction. Its final sentence tells Claude which way to lean when unsure. The prompt raises the likelihood of parallel calls.